A comic shop's inventory tool tried four prompt variants for back-issue blurbs, each as its own bulk job. All four have finished and the winner is saved in the shop's database. The developer assumes the three rejected runs must sit there until they age out on their own.

They don't have to. The runs were made with the Message Batches API, which processes Messages requests asynchronously and keeps a batch's requests and responses for up to 29 days after creation. Once a batch has finished processing, it can be deleted at any time:

```
DELETE /v1/messages/batches/{batch_id}
```

The developer sends this request three times, putting each rejected batch's ID in place of `{batch_id}`. The call has to come from the Workspace where the batch was created, since batches are isolated to it. Had one variant still been in progress, it would need to be canceled before deletion.